An idle Claude Managed Agents session has not always finished its turn. The TypeScript reference custom tool loop (beta sessions API) keeps going when the stop reason type is `requires_action`, and counts the turn as over for any other type. Seeing `user.message`, `user.define_outcome` or `session.status_running` undoes that finished mark. Pending tool calls are discarded at three points: a finished turn, `session.deleted` and `session.status_terminated`. The finish check reads `stop_reason.type` on the `session.status_idle` event.

```typescript
if (event.type === "session.status_idle") {
  done = event.stop_reason.type !== "requires_action";
  if (done) calls.clear();
}
```